# Self-check quiz: ready for Claude Mythos 5.2?

These questions suit a verified organization replacing `claude-mythos-5-1` with `claude-mythos-5-2` in Messages API code.

**1. A `tools` entry has type `computer_20251124`. Where does it still work with Claude Mythos 5.2?**
Only on Amazon Bedrock. Every other platform returns a 400 error. Declare `computer_toolset_20260801` and update the agent loop for the toolset.

**2. With the advisor tool (beta), an executor model is paired with an advisor model. Which advisors can a Claude Mythos 5.2 executor use?**
The advisor's `model` must be `claude-mythos-5-2` or `claude-fable-5-2`.

**3. A response includes an empty `thinking` block. Should the next request omit it?**
No. Every `thinking` block goes back unchanged on every turn, and empty ones count.

**4. Your code assembles the `messages` array itself. What must be done before launch?**
Test it against `claude-mythos-5-2` for edits to earlier turns, fix each `prefix_binding_mismatch` entry, and keep the history append-only, so that new turns are added and old ones are left alone. An append-only history also keeps the prompt cache warm.

**5. A saved conversation is replayed from an unrelated account. What happens to its reasoning?**
The API drops Claude Mythos 5.2 thinking blocks that another account produced. Replay through the producing account or one linked to it.

**6. A response has `stop_reason: "refusal"`. What gets read first?**
Read `stop_details.category` before the response content.

**7. Can measurements and prompts from Claude Mythos 5.1 be reused as they are?**
They need another look. Re-run the effort sweep, set new cost and latency baselines, and review the system prompts, skills and other instructions being carried over.